Pipeline velocity, conversion rates and source effectiveness are three of the five metrics in the `recruiting-pipeline` skill of Anthropic's HR plugin, published in the anthropics/knowledge-work-plugins repository. The skill defines pipeline velocity as days per stage. Conversion rates measure stage-to-stage drop-off. Source effectiveness captures which channels produce hires. The stages these metrics refer to are Sourced, Screen, Interview, Debrief, Offer and Accepted.